Someone building a crossword-clue generator on the Claude API has a long list of setups to time, and has been guessing each one's cost by copying the current setup's figure. Only the current setup, the baseline, has a measured cost per request.

In a measured latency search, where many changes are weighed on an eval, every other configuration (one combination of model, effort and thinking) is priced from a small check that the API accepts it. The check is about twenty requests, spread over the task types, such as anagram clues, puns and plain definitions. Three things are read from it: whether the API accepted the requests, how many tokens they used, and how many seconds they took. The developer draws no conclusion about clue quality from those twenty replies; quality is judged in the passes over the eval.